Not every Linked billing app on Claude Platform goes through Anthropic's review. In the Linked billing beta, publishing an app ordinarily leads to a review, and the exception depends on how your organization pays: if Anthropic sends your organization invoices for its API usage, the review is skipped for your app. That payment arrangement is called invoiced billing.